An engineering manager has a mixed team. One developer started using Claude last month, and another has shipped several AI features. She wants to know whether Anthropic's developer conference would suit both of them, or only the veteran.

According to Anthropic, Code with Claude is designed for software developers, engineers and technical leaders who are building with AI. That covers the manager herself as a technical leader, along with both of her developers. Anthropic also says the event has sessions tailored to each level, whether an attendee is just getting started with Claude or is an experienced builder. The newcomer and the seasoned developer both fall within the intended audience, and each can look for sessions matched to their experience.